**How much, how fast and for whom: accounting for traffic on Claude Platform**

An application that serves many customers raises several accounting questions, and Claude Platform answers each with a different mechanism.

The narrowest question is what a single call consumed. The Claude API's Create a Message endpoint returns a `usage` object in its response, with counts that include cache tokens and thinking tokens, and it returns a stop reason next to it. The reference at `https://platform.claude.com/docs/en/api/messages/create.md` describes these fields and the event types used when streaming.

A wider question is what was used and spent over a period. The Usage and Cost Analytics API provides usage endpoints and cost endpoints, with dimensions and filters for slicing the data. It uses a beta header, and queries are subject to limits on the date range and on time buckets. Credentials are documented separately for each organization type and platform. Teams that still call the legacy reports have a migration table that maps those reports to this API.

A third question is whom a request was made for. User Profiles address it: a profile can be created, updated and deleted, and the SDKs can attribute a request to a profile. Each cloud platform has its own documented rules for profiles, and an eligibility check shows which customers are eligible for zero data retention.

The last question looks forward: how much traffic is allowed. Rate limits set that ceiling. No single figure applies everywhere, because the limits vary with both the tier and the model; `https://platform.claude.com/docs/en/api/rate-limits.md` holds the current values.